**Q: Steps to get the Research Desk running locally?**

You need Node.js 22+ and an Anthropic API key with Managed Agents access. From the `research-desk/` directory of anthropics/cwc-workshops, run:

```bash
npm install
cp .env.example .env.local        # set ANTHROPIC_API_KEY and EDGAR_IDENTITY
npm run dev                       # http://localhost:3100
```

`EDGAR_IDENTITY` is the contact string the SEC requires on automated requests. The app serves at http://localhost:3100.

In the app, first do **Setup → Provision the desk**, which is needed one time. After that, **Scorecards → Analyze NVDA** lets you watch a single analyst closely, and **Desk** is where you talk to the head of research agent.